A paraplanner assembling a family's holdings breakdown spots a dagger mark beside one mutual fund and asks whether it means the fund should be sold. It does not. In the drift-analysis template of the portfolio-rebalance-review skill, from Anthropic's Claude for Financial Advisors plugin, the mark comes with the note "† flagged by [platform]; not a recommendation".

The mark belongs to Current Allocation, a table with the columns Asset Class, Value and % of Household whose total row reads 100%. Under the table sits a Fund health line, which lists the analytics platform's flags per holding, as the platform returned them, each marked †. The note appears only when a line carries the mark. The Fund health line is omitted when the analytics pass did not run or returned no flags.